**Q: Risk detection paused one of my agents on our self-hosted Managed Agents server. I'm a regular user and can't get it going again. What am I missing?**

You need an administrator. On a self-hosted Claude Managed Agents server, an agent that was paused by risk detection, or paused by an administrator, can be resumed by an administrator only. Ask one of yours to do it.

If the agent's page shows no **Resume** at all, risk detection might be turned off on the server. That happens, for example, when the server uses your own authorization service, when it is set up for several tenants, or when the `risk_detection.serve` setting is `false`. Whoever runs the server can work through those causes.